**Q: I already have a JSON file full of claims. I assume I need to execute a whole Vouch pipeline with /vouch-run before I can get them checked?**

That isn't necessary. The Vouch plugin includes vouch-verify for this case. It runs the vouch adversary, the plugin's claim checker, against a list of Claims and writes verified verdicts. The Claude marketplace listing says to use it standalone, without /vouch-run, when you already have a JSON file of claims and want survival scores attached. The /vouch-run route executes a pipeline's stages in sequence, whereas vouch-verify starts from the list of claims you supply.